# Worked Example: Reading a Retrieve API Key Response

An administrator calls Retrieve API Key, the Claude Admin API endpoint that describes one organization API key by its ID and requires an Admin API key. The example 200 response reads:

```json
{
  "id": "apikey_01BcDeFgHjKmNpQrStUvWxYz",
  "created_at": "2024-10-30T23:58:27.427722Z",
  "created_by": {
    "id": "user_01WxYzAbCdEfGhJkMnPqRsTu",
    "type": "user"
  },
  "expires_at": "2024-10-30T23:58:27.427722Z",
  "key_type": "user",
  "name": "Developer Key",
  "partial_key_hint": "sk-ant-api03-R2D...igAA",
  "principal": {
    "type": "user_actor",
    "user_id": "user_01WxYzAbCdEfGhJkMnPqRsTu"
  },
  "scope": {
    "type": "workspace",
    "workspace_id": "wrkspc_01AbCdEfGhJkLmNpQrStUvWx"
  },
  "status": "active",
  "type": "api_key"
}
```

**What fields came back?** There are eleven at the top level: `id`, `created_at`, `created_by`, `expires_at`, `key_type`, `name`, `partial_key_hint`, `principal`, `scope`, `status` and `type`. The secret value is absent, since this endpoint never returns it.

**Who created the key?** The `created_by` object answers this with an `id` beginning `user_` and a `type` of `"user"`.

**What does `principal` contain?** It is a separate object whose `type` is `"user_actor"` and whose identifier is stored under `user_id`. In this example the same user ID appears in both `created_by` and `principal`, under different field names.

**Which workspace is involved?** The `scope` object has `type` `"workspace"`, and its `workspace_id`, which starts with `wrkspc_`, ties the key to that workspace.

**What is the key's current description?** Its `name` is `"Developer Key"`, its `key_type` is `"user"` and its `status` is `"active"`. The `created_at` and `expires_at` fields hold timestamps in the form `2024-10-30T23:58:27.427722Z`.